**I'm adding up tokens from Claude API traces, and I worry about model work that happens behind the scenes. Are advisor calls and session compactions traced?**

Both have been covered since December 16, 2026. On that date API tracing was extended to the advisor tool's calls to its model: each call got an `anthropic.model_request` span carrying the advisor's model and token usage. The same day, API tracing began covering compactions in Claude Managed Agents sessions. For a compaction, the model and token usage were placed on the spans for its model requests, so any query that read them from the compaction span, `anthropic.compaction`, needs updating before you trust your totals.